Duplicate rows are piling up in a reviewer search index built from claude.ai chats, and some renamed chats still show their old titles. The index resumes each run from a saved position in the Compliance API's List chats results, sorted with `order_by=updated_at`.

Both symptoms follow from how this Claude Enterprise endpoint orders chats. A chat reappears ahead of the saved cursor (the stored `last_id`, sent back as `after_id`) in three cases: it receives a new message, it is moved into or out of a project, or it is deleted in claude.ai. Other edits, such as a rename, are not guaranteed to bring it back.

To stop the duplicates, the developer processes results idempotently, keyed by chat `id`, so a returning chat replaces its existing row. The index also should not count on the incremental walk to deliver renames.